# How to turn off Claude Code's critical-path removal prompt

Claude Code's `bypassPermissions` mode skips nearly every permission prompt, but in the terminal it still asks before a Bash `rm` or `rmdir` that targets a critical path, such as your working directory itself. From Claude Code v2.1.311 on, the environment variable `CLAUDE_CODE_EVEN_MORE_DANGEROUSLY_SKIP_PERMISSIONS=1` removes that prompt in that mode.

**Before you start.** You are giving up a safety prompt for destructive deletes, and a command such as `rm -rf ~` can then run without asking. Do this only in an isolated environment whose contents you can afford to lose.

**1. Set the variable in your shell and launch from that shell.** Claude Code looks only at the launch environment. A value in a settings file's `env` block is ignored.

macOS, Linux, WSL:

```bash
export CLAUDE_CODE_EVEN_MORE_DANGEROUSLY_SKIP_PERMISSIONS=1
claude --permission-mode bypassPermissions
```

Windows PowerShell:

```powershell
$env:CLAUDE_CODE_EVEN_MORE_DANGEROUSLY_SKIP_PERMISSIONS = "1"
claude --permission-mode bypassPermissions
```

Windows CMD:

```batch
set CLAUDE_CODE_EVEN_MORE_DANGEROUSLY_SKIP_PERMISSIONS=1
claude --permission-mode bypassPermissions
```

**2. Read the startup line.** Claude Code prints a line at launch that says whether the variable is working. A `-p` run writes it to stderr, and an Agent SDK app has to pass the `stderr` option to read it.

**3. Watch for the line when you don't expect it.** If Claude Code prints a notice about this variable in a session where you never set it, something else is setting it. Track down the place, for example your shell profile, and delete it there.